`page.data` comes back empty. A developer at a multinational brewery has checked both Slack IDs twice, the channel plainly exists in Slack, and this Python lookup still prints nothing:

```python
client = anthropic.Anthropic()

page = client.beta.organization.claude_tag.slack_channels.list(
    slack_workspace_id="T01ABCD2EFG",
    slack_channel_id="C05HJKL6MNP",
)

for channel in page.data:
    print(channel.id)
```

The call belongs to the Claude Tag API, which manages Claude's settings in Slack. It is in beta, is limited to Claude Enterprise organizations, and needs an Enterprise Admin API key. When the list is empty, the fix is to set up the channel, which gives it the `slch_` ID that updates require.

Order matters for the brewery, because it runs a Slack Enterprise Grid. In a Grid, the developer first looks for the channel under the Grid's ID, and sets it up only if that search also finds nothing.